**Claude Console login options**

The Claude Console, where a Console account gives access to the Workbench and the Claude API, presents two options for logging in. "Continue with Google" signs you in with your Google account credentials. "Continue with email" sends a login link to the email address you enter. Members of an organization that has configured single sign-on for the Console are redirected to their SSO provider when they attempt to log in.